Developers who want custom PIN codes in the Zoom Cobrowse SDK are sent to two places by the zoom-cobrowse-sdk skill in the Zoom plugin for Claude: the `enable_byop` part of `concepts/jwt-authentication.md`, and the skill's Bring Your Own PIN (BYOP) example. Those who plan to integrate through npm rather than the CDN are directed to that same BYOP example.